A developer building a meeting-notes app has to show words on screen as people talk in Zoom while storing only finished text. He needs a way to tell in-progress text from settled text.

The Zoom plugin for Claude, in Anthropic's knowledge-work-plugins repository, shows how in its transcript example for Zoom RTMS (Realtime Media Streams). Messages from Zoom's built-in transcript stream carry `text`, `speaker_id`, `timestamp` and `is_final`, and that last flag decides the path.

```javascript
function processTranscript(message) {
  const { text, speaker_id, timestamp, is_final } = message;
  if (is_final) {
    saveTranscript({
      speaker: speaker_id,
      text: text,
      timestamp: timestamp
    });
    analyzeWithAI(text);
  } else {
    updateLiveCaption(text);
  }
}
```

Final segments are saved and can optionally be analyzed with AI; the example's prompt is "Extract action items from this meeting segment." Partial segments update the live caption in real time.